Between 2000 and 4000 highly variable genes is the range to keep for scvi-tools models, according to the scvi-tools skill of Anthropic's bio-research plugin. Reducing the data takes two steps. The genes are first selected, with the skill's example at the low end of the range:

```python
sc.pp.highly_variable_genes(adata, n_top_genes=2000, batch_key="batch", layer="counts", flavor="seurat_v3")
```

The object is then cut down to the genes marked in `adata.var['highly_variable']`:

```python
adata = adata[:, adata.var['highly_variable']].copy()
```

The skill labels this requirement "HVG selection".